A platform engineer named Wen keeps a shell-command check in its own file and wants to add one small formatting step to the same Claude Code plugin without creating another file. In the manifest, `.claude-plugin/plugin.json`, the `hooks` key can be an array that holds a file path and an inline hook together:

```json
{
  "hooks": [
    "./config/extra-hooks.json",
    {
      "PostToolUse": [
        {
          "matcher": "Write|Edit",
          "hooks": [
            { "type": "command", "command": "\"${CLAUDE_PLUGIN_ROOT}\"/scripts/format.sh" }
          ]
        }
      ]
    }
  ]
}
```

The inline entry is the bare event map. The file named in the array, `config/extra-hooks.json`, must carry a top-level `"hooks"` wrapper or it fails to load:

```json
{
  "hooks": {
    "PreToolUse": [
      {
        "matcher": "Bash",
        "hooks": [
          { "type": "command", "command": "\"${CLAUDE_PLUGIN_ROOT}\"/scripts/check-command.sh" }
        ]
      }
    ]
  }
}
```

Claude Code also merges both entries with the plugin's `hooks/hooks.json` if Wen has one.